Capacity planning for the Claude API should add together traffic marked `"us"` and traffic marked `"global"`, since both draw from one rate limit pool. An organization that is rate limited on requests using one value gains no fresh allowance by switching to the other. The setting that carries these values is `inference_geo`, named `InferenceGeo` in the C# and Go SDKs and `inferenceGeo` in the Java and PHP SDKs.